Once a single agent handles requests and nothing is routed, most conflicts about which specialist to call first go away. Until then, the sample support desk had two to settle: whether orders or shipping comes first, and how a returns-first rule fits requests that mix several topics. The audit dated 2026-10-08 did not pick a winner. It put the choice to the owners under the heading "Router team rules" in the support-desk example plan of single-agent-loop-kit, Anthropic's GitHub repository, citing lines 17 to 19 of `router.md`.